**Q: About to fill in Anthropic-held credentials for our Claude connector. What has to exist on our side first?**

Before you enter anything in the developer portal for `oauth_anthropic_creds`, set up a confidential client in your authorization server. That means two things:

1. Create a client ID and a client secret for Claude.
2. Register this redirect URI for the client:

```
https://claude.ai/api/mcp/auth_callback
```

Then enter the client ID and secret in the portal. This client is shared by claude.ai on the web, Claude Desktop, Claude mobile and Cowork. Claude Code doesn't use it and relies on its own Client ID Metadata Document and a loopback redirect, so plan for Claude Code separately.